**Q: My designer gave me only an SVG logo for our MCP server. Will every client that shows icons render it?**

That isn't guaranteed. Under the Model Context Protocol proposal SEP-973 (created 2025-07-15), clients that support rendering icons MUST support at least `image/png` and `image/jpeg` (and `image/jpg`), which it describes as safe and universally compatible. Two further formats sit at the weaker SHOULD level: `image/svg+xml`, which is scalable but requires security precautions, and `image/webp`, a modern and efficient format. Since `icons` is a list, you can offer a PNG alongside the SVG so that a client meeting only the mandatory set has something to show. These rules apply only to clients that render icons, and the current MCP specification is authoritative.